In "Configuring Claude: Guidance for Enterprise Admins", Anthropic's webinar for Claude Enterprise administrators, one of the listed learning topics is choosing org defaults. Under that heading the webinar covers the default model and model access, data retention, and the settings that it describes as mattering most for solid governance. The Anthropic Customer Success team runs the session, which is aimed at admins setting up their org for the first time.